While reviewing Terraform output, a platform lead called Ingrid spots what looks like a contradiction: an Anthropic telemetry destination exports only metadata, yet it still reports a cap on content size. Nothing is misconfigured. In the Anthropic Terraform provider's `anthropic_beta_telemetry_destination` data source, a destination whose `traces.content_mode` is `metadata_only` keeps its `traces.max_content_bytes` value, the most bytes of content that one exported span can contain. The stored value applies once `content_mode` is `content`. Reading the two attributes side by side shows whether the cap is in effect:

```hcl
data "anthropic_beta_telemetry_destination" "review" {
  destination_id = "tdst_..."
}

output "mode" {
  value = data.anthropic_beta_telemetry_destination.review.traces.content_mode
}

output "cap" {
  value = data.anthropic_beta_telemetry_destination.review.traces.max_content_bytes
}
```

If the mode later becomes `content`, the kept number is the size to which the API shortens longer content.